**Q: I've heard the Claude Code Migration Kit won't accept Claude just telling you how many rows the gap inventory has. True?**

True. After the orchestrator merges the classifiers' shards into one inventory file, the kit's gap inventory prompt requires it to report a mechanical receipt: the `wc -l` output of the merged file. A narrated total, meaning a number stated in prose, is not accepted in its place. The prompt gives the reason from experience, noting that Run 2's narrated total didn't reconcile, and it adds that "the count is the audit."